# Design note: how far `userPluginMarketplacesEnabled` reaches

**Context.** Claude Desktop on third-party (3P) installs plugins from marketplaces. Some marketplaces are provisioned by the organization, and users can add others. This note records the effects of setting `userPluginMarketplacesEnabled` to `false` in the managed configuration.

**In the app.** Every marketplace that the organization didn't provision is hidden, and the app neither installs nor loads its plugins. Marketplaces registered from a terminal are hidden too, Anthropic's official marketplace among them, so that one has to be provisioned if users need it. The effect is reversible: installed plugins remain on the device and load again once the setting is lifted. Uploaded plugins and the organization plugins directory aren't affected.

**In Code sessions.** From Claude Desktop 6.28899.2, plugins kept in `.claude/skills` folders don't load, which means their hooks and MCP servers don't run. Plain skills in the same folders load as before. The `/plugin-authoring` command is off.

**Outside its reach.** Claude Code in a terminal ignores the key, so marketplace restrictions for the terminal belong in Claude Code's managed settings. A device that receives Claude Code managed settings needs marketplace restrictions there for a second reason: in Code sessions, those settings can take precedence over the app's restrictions.

**Alternative considered.** The key is all or nothing for user-added marketplaces. Claude Desktop 20.24353.0 or later offers finer control: `strictKnownMarketplaces` or `blockedMarketplaces`, set in the Enterprise Admin Console's JSON, lets an administrator choose which marketplaces users can add. Lists saved earlier apply too, so they need a review before devices update.